**Self-test: Java and C# exception classes for the Claude API**

Answer each question before reading the response below it.

**1. A request is sent with a revoked API key and returns 401. What is thrown?**
The Anthropic Java SDK throws `UnauthorizedException`. The C# SDK throws `AnthropicUnauthorizedException`.

**2. Which classes represent a 403?**
Here the two SDKs use different words: `PermissionDeniedException` in Java and `AnthropicForbiddenException` in C#.

**3. How is the network-failure class spelled?**
Java writes `AnthropicIoException` with a lowercase `o`. C# writes `AnthropicIOException` with both letters capitalized.

**4. What covers a status of 500 or higher?**
Java uses `InternalServerException`, and C# uses `Anthropic5xxException`.

**5. For which statuses is the C# name simply the Java name with an `Anthropic` prefix?**
Besides 401, there are four. Java's `BadRequestException` (400), `NotFoundException` (404), `UnprocessableEntityException` (422) and `RateLimitException` (429) correspond to `AnthropicBadRequestException`, `AnthropicNotFoundException`, `AnthropicUnprocessableEntityException` and `AnthropicRateLimitException`.

**6. Where do the Java classes live, and what are the base classes?**
They are in `com.anthropic.errors.*`, with `AnthropicServiceException` as the base. The C# base is `AnthropicApiException`, and every 4xx C# exception additionally inherits from `Anthropic4xxException`.

**7. Write the Java catch chain.**

```java
try {
    // Claude API request
} catch (NotFoundException e) {
    // 404
} catch (RateLimitException e) {
    // 429
} catch (AnthropicServiceException e) {
    // base class last
}
```

The C# equivalent catches `AnthropicNotFoundException`, `AnthropicRateLimitException` and `AnthropicApiException`, in that order.